Advisor benchmark results from Anthropic compare each pairing with its executor (the model running the loop) alone at the same effort. On an internal agentic-coding benchmark, Claude Opus 5.5 with a Claude Fable 5.1 advisor scored 1.7 points higher, at the edge of run-to-run noise. On GPQA Diamond, Claude Haiku 5.5 or Claude Sonnet 5.5 with a Claude Opus 5.5 advisor stayed within noise. On Chartography, Opus 5.5 with a Fable 5.1 advisor scored 7 points lower, beyond noise. Only the coding executor consulted often.